`@anthropic-ai/sdk` must not be listed in the `package.json` of an ecosystem test project in the Anthropic TypeScript SDK repository. Such a project pins every dependency it does list to an exact version and commits its lockfile. The runner does a frozen install from that lockfile and then adds the packed SDK, `../.pack/anthropic-ai-sdk.tgz`, on top. As a result, the lockfile never pins a previous build of the SDK.